A script at an online pharmacy's engineering office has printed Claude's GitHub access for months. Now its author wants the same script to grant a new repository as well, and wonders whether the existing credential is enough.

The answer depends on the key's scopes. The script works with a Claude Tag Bundle, which gives Claude repository access wherever it is attached in Slack, through the Claude Tag API. That API is in beta and open only to Claude Enterprise organizations. Beyond the general Claude Tag API prerequisites, the Bundle repositories endpoints need an Enterprise Admin API key, placed in `ANTHROPIC_API_KEY`.

Reading a Bundle's write access and read-only lists takes the `read:claude_tag` scope. Changing them takes `write:claude_tag`. A key that carries only `read:claude_tag` covers the printing job, so the extended script, which both reads and changes the lists, needs a key with both scopes.